**How do we shut out a leak on an MCP tunnel marked "This is a beta tunnel"?**

*Research preview MCP tunnel in claude.ai, banner reads "This is a beta tunnel", credential leaked. Can we lock it down and keep it?*

No. After any leak, cutting off this kind of tunnel ends with archiving it, and archiving is permanent. The steps are:

1. On the **Tunnels** page, an Owner revokes each active Tunnels API key with **Manage keys** under **Tunnels API**.
2. In **Organization settings > Connectors**, an Owner removes each custom connector that points at the tunnel domain.
3. The Owner archives the tunnel.
4. You contact your Anthropic account team.

More work follows if a private key, cluster, host or Owner's account could also be exposed.